Claude's monthly recap shows how a user works with Claude each month, but it does not cover work that runs only on the user's own computer. Anthropic gives local Claude Code sessions as an example of such work. A person who ran Claude Code locally during a month will therefore not find those sessions reflected in the recap for that month.